**Monitoring waits and given-up sessions on a self-hosted runner orchestrator**

How often Anthropic gave up starting a runner for a session, broken down by cause, is counted by `claude_code_self_hosted_orchestrator_sessions_given_up_total`. To separate the wait of a re-opened session from that of a new one, look in the orchestrator's `/metrics` for `claude_code_self_hosted_orchestrator_session_queue_wait_by_reason_seconds`. Both metrics belong to the Claude Code self-hosted runner orchestrator and arrived on November 19, 2026, in version 2.1.328.